`claude-md-composer` is the one skill included in the Claude Md Composer plugin, which is listed in the Claude marketplace. The skill's description says that it audits, composes, and refactors CLAUDE.md files so they stay under the token budget. It is the only item shown under the plugin's "What's included" heading, where it is labeled as a Skill.